**Checking a model picker against what packaged instructions need**

A sports statistics site lets editors choose which Claude model writes match recaps. The recap rules are packaged as a folder that Claude loads on demand, and the developer wants the dropdown to offer only models that can use it.

The folder is an Agent Skill, a package of instructions, metadata and optional resources. Agent Skills are supported on these models:

- **Fable:** `claude-fable-5-2`, `claude-fable-5-1`, `claude-fable-5`
- **Mythos:** `claude-mythos-5-2`, `claude-mythos-5-1`, `claude-mythos-5`, `claude-mythos-preview`
- **Opus:** `claude-opus-5-6`, `claude-opus-5-5`, `claude-opus-5`, `claude-opus-4-8`, `claude-opus-4-7`, `claude-opus-4-6`, `claude-opus-4-5-20251101`
- **Sonnet:** `claude-sonnet-5-6`, `claude-sonnet-5-5`, `claude-sonnet-5`, `claude-sonnet-4-6`
- **Haiku:** `claude-haiku-5-5`, `claude-haiku-4-5-20251001`

The developer filters the dropdown to these twenty IDs, copied exactly. Two of them carry a date suffix: `claude-opus-4-5-20251101` and `claude-haiku-4-5-20251001`.